**Q: Am I right that Claude Code's background agents now move to a new version on their own, so I don't sit waiting when I attach to one?**

You are, starting with Claude Code 2.1.206. Background agents upgrade to the new version in the background right after a Claude Code update. Before that release, the cost came when you attached, in the form of a slow stale-session upgrade.

Version 2.1.206 also changed a shortcut in the agents view, the list of sessions shown by `claude agents`. Pressing Ctrl+X there permanently removes a completed session, so use it only on sessions you no longer want.